**We're moving our TypeScript service from plain to streamed `/v1/messages` calls. Does our billing error handling carry over unchanged?**

Only partly. With Claude Platform OAuth linked billing (beta), which charges requests to a customer's linked organization, the Anthropic TypeScript SDK's `PaymentRequiredError` covers HTTP `402` responses. A streamed reply that `linked_organization_billing_unavailable` cuts has already returned `200`, so that class doesn't catch it.

The failure arrives inside the stream as an `error` event. Recognize it by these two values:

```
error.type               = "billing_error"
error.details.error_code = "linked_organization_billing_unavailable"
```

Keep the existing handler for refusals that come before a reply starts, and add a check for this event. When it appears, the customer's credit usually ran out, though a suspension can also be the cause.